Diego, a support team lead, has Claude create tickets in an external tracker from a Claude Code cloud session. One afternoon the connection broke during a request. He couldn't tell whether the ticket existed, and he worried that a second attempt would produce a duplicate.

The tracker is connected as an MCP (Model Context Protocol) tool, and the call went through the cloud session's proxy. Claude Code 2.1.326, released on November 16, 2026, improved MCP tool errors for this case: when a call through the session's proxy is cut off after it was sent, Claude is told that the outcome is unknown.

The improvement covers cloud sessions and calls interrupted after sending. It doesn't settle whether the action took place. Since the ticket may or may not have been created, Diego can look in the tracker before asking for the call to be repeated.